The content hash in a Compliance API export is computed for each individual record and stored with it. It is one of four provenance values that support chain of custody for data pulled from Anthropic's Compliance API. The remaining three describe the request and the run: the source endpoint that returned the record, the query parameters that were sent, and the timestamp of the run. The integration that performs the export keeps all four alongside the records it archives.